A client toolset such as Claude's computer use toolset (`computer_toolset_20260801`) is defined by Anthropic but executed by the developer. Claude never connects directly to the container or virtual machine it is working on. It emits `tool_use` blocks through the Claude API, and the application receives them, translates each one into an action in its own computing environment, captures the outcome, and returns it to Claude. Screenshots and command outputs are typical outcomes. The toolset isn't currently available in Claude Managed Agents.